**Troubleshooting the context document in AI Fluency for K-12 Educators**

In Claude Academy's AI Fluency for K-12 Educators course, each educator builds a context document, a short text that gives AI context about them. It gets reused and expanded across the course, so problems are worth correcting early.

**The AI does not seem to know what you want from the conversation.** State the purpose at the start: you are an educator building a context document for future AI collaborations. Share the values notes you wrote beforehand, then ask the AI to interview you on five topics, namely your role, students, constraints, goals and the values that should guide your AI use.

**An interview question invites you to talk about a particular student.** Leave out any student-identifying details. That rule holds for the whole conversation, even though your students are one of the interview topics.

**The draft is long, or it opens with your job title.** Ask the AI for a short, reusable version in the intended order. Core values come first, followed by role, students and goals.

**The draft misstates something you said.** Reviewing the synthesis and fixing what is wrong are part of the exercise. This review is a case of Discernment, the competency in the 4D Framework for AI Fluency that means critically evaluating AI's work. Discernment pairs with Description in the Description-Discernment loop.

**You cannot locate the document in a later lesson.** Save it somewhere you will find it again as soon as the review is done, since you will add to it as you learn how you want AI to fit your practice.